**Which token claims line up with which issuer fields?**

*I decoded a token from our identity provider and can see `iss`, `aud` and some groups. Where does each go in the self-hosted Claude Managed Agents settings?*

Each one corresponds to a field of your entry under `auth.issuers`:

* `issuer_url` has to equal the token's `iss` claim.
* `audiences` is the list of values that the `aud` claim can carry, for example `api://cma-server`, the identifier under which you registered the server in the provider.
* `roles` maps a group to one of three roles: `admin`, `developer`, or `user`.

A token can contain groups that match more than one `roles` entry. In that case the highest matching role wins, so a person in one group mapped to `admin` and another mapped to `developer` becomes an `admin`.